**I've inherited a script that pulls the Messages usage report from api.anthropic.com, and I'm rewriting its request code. How should it pass my key, and which version header goes with it?**

Anthropic's curl example for Get Messages Usage Report (`GET /v1/organizations/usage_report/messages` on `api.anthropic.com`) passes the key as a bearer token and names the API version in a second header:

```bash
-H 'anthropic-version: 2026-10-21' \
-H "Authorization: Bearer $ANTHROPIC_API_KEY"
```

The `Authorization` line uses double quotes so that the shell substitutes the value of the `ANTHROPIC_API_KEY` environment variable. The version value, `2026-10-21`, is a literal string, so single quotes work there. Since you're rewriting anyway, consider that this endpoint is part of the legacy Usage and Cost API, and new integrations should use `GET /v1/organizations/analytics/usage` in the Usage and Cost Analytics API.